The frontmatter `name` field of a Claude Code plugin agent replaces only the last part of the agent's scoped name, the part otherwise taken from the file name. The plugin name and any subfolder names under `agents/` stay in place. Suppose `agents/review/security.md` in a plugin named `my-plugin` starts with this frontmatter:

```markdown
---
name: audit
---
```

Claude Code loads that subagent as `my-plugin:review:audit`, where it would have been `my-plugin:review:security` without the field.